`rfq_issued_at`, the timestamp for when an alternate-source request for quotation goes out, is deliberately absent from the supplier-caused flag contract in Anthropic's claude-for-manufacturing plugin. It belongs to `supplier-quote-request`, which consumes the flag and cannot write back into a payload it received without reversing the direction of flow. That skill keeps the stamp in its own sourcing record instead. The contract carries only the two stamps that exist when it is emitted, `escape_detected_at` and `determination_made_at`, and calls this the only arrangement where each stamp is written by the skill that owns the event.